**Q: I've run support ops for years, and my understanding is that the Zapier for Customer Support plugin can push bug reports over to an engineering tracker like GitLab. Do I have that correct?**

You do. The Claude marketplace listing for Zapier for Customer Support says that it escalates bugs to GitHub, GitLab or Shortcut, so GitLab is one of three named destinations. Two other queue-management tasks appear in the same listing. The plugin can flag urgent tickets, and it can send a daily ticket digest. Bug escalation, urgent flags and the digest all work through Zapier, like the rest of the plugin.